Nadia, an administrator at a software consultancy, pre-approved the tools of a plugin's issue-tracker server. A developer tells her that the approval prompt is gone in one part of the app but still shows up elsewhere, and she suspects a typo.

The behavior can be expected. Her entry in the `managedMcpServers` key of Claude Desktop on 3P has `transport` set to `policy-only`, which connects to nothing and only sets the tool policy of a plugin's MCP server. When the plugin server is one that Claude Code runs, `allow` in `toolPolicy` removes the prompt only in the Claude tab, and only in Manual mode.

Its other limits are the ones listed for `permission` in `orgPluginSettings`. Nadia asks the developer which tab and mode showed the prompt, then checks those limits before she changes the entry.